**The life of an External Storage entry under Terraform, from arrival to removal**

In the Anthropic Terraform provider (source address `anthropics/anthropic`, public beta), `anthropic_beta_external_storage` stands for a storage bucket that an organization keeps in its own cloud account. Its handling under Terraform can be followed in four stages.

**Arrival.** Storage comes under Terraform through a create or an import. A create activates the storage. An import does not, because Terraform doesn't activate storage that it imports.

**Service.** Once the storage is attached to workspaces, Anthropic writes inference data to the bucket from each of them.

**A delete while in use.** The Anthropic API will not delete storage that is in use. Two Terraform operations run into this refusal: a destroy, and any change that replaces the storage. Either one fails with the API's message, and the storage stays in Terraform's state.

**Removal from `draining`.** A refusal has a further consequence for storage whose status is `draining`. There, a refused delete can start a removal, and that removal cannot be undone. The sign is `status.draining.removal_started`, a boolean that is then true. From that point the storage can't be attached, and another destroy completes the removal. A failed destroy of draining storage therefore does not always mean that the storage was left as it was.